**Async tools and the gap between call and result**

Async tools on the Claude Messages API let an application answer a slow tool call right away with a `tool_result` block whose `status` is `"running"`, then send the outcome in a second `tool_result` block later. The feature needs no beta header of its own. One security consequence is that the result can appear much later in the conversation than the call. That distance raises the chance that someone can use prompt injection, meaning planted text meant to redirect Claude, to make fake text look like the tool's result.